The SDK namespace for workspace management in the Claude Platform Admin API is spelled according to language. Python uses `client.organization.workspaces`. Java and Rust use method calls, `client.organization().workspaces()`. C# and Go capitalize both names, as in `client.Organization.Workspaces`. PHP writes `$client->organization->workspaces`. Every form exposes the same Admin API workspace endpoints, and all of them require Admin API credentials.